A developer building a trivia-writing agent assumed that each run disappears once the questions are delivered. Weeks later he notices that the conversations from his early tests still exist.

That is how Claude Managed Agents (beta) works. Sessions are stateful resources, and their transcripts persist until you delete them. The product is not eligible for zero data retention (ZDR), with one exception: self-hosted Managed Agents under Legacy ZDR.

To clear out the old tests, he has to delete those sessions himself. The recommended practice is to store any events worth keeping in his own logs and to delete sessions that he no longer needs. Finishing a run does not remove its transcript, so deletion should be a deliberate step in his application.